On Google Cloud, a developer who plans to return `search_result` blocks (retrieved text with a source and title) from a tool to an agent in Claude's Managed Agents has to check which offering is in use. That combination is listed for Claude Models on Google Cloud (Anthropic managed) and isn't listed for Claude Models on Google Cloud (Google managed). A developer who calls only the Messages API can send search results on either offering.